A 2/3 majority is needed for a scope change in a Model Context Protocol (MCP) Working Group, while a simple majority settles routine matters, and either way 50% of active WG Members must make quorum. Input from Core Maintainers counts as advice unless it is explicitly declared binding, and every vote is recorded with its rationale. These are the formal vote rules in SEP-2149, a Final proposal created 2025-01-15. Such a vote follows a WG Member's block of lazy consensus, or a request from a Lead or at least three WG Members.